`handleEvent` in the Zoom plugin's production webhook server example (anthropics/knowledge-work-plugins) is an async function whose `switch` routes `meeting.started`, `meeting.ended` and `recording.completed` to their own handlers and logs every other event as unhandled. The same server offers a `GET /health` endpoint that returns a status of `'ok'` with a timestamp, and it exits with code 0 when it receives `SIGTERM`.

```javascript
async function handleEvent(event, payload) {
  switch (event) {
    case 'meeting.started':
      await handleMeetingStarted(payload);
      break;

    case 'meeting.ended':
      await handleMeetingEnded(payload);
      break;

    case 'recording.completed':
      await handleRecordingCompleted(payload);
      break;

    // Add more event handlers as needed
    default:
      console.log(`Unhandled event: ${event}`);
  }
}
```